# Briefing for Supervising Attorneys: Verifying a marketing-claims-review Draft

**Subject.** The marketing-claims-review skill belongs to the product-legal plugin in Anthropic's claude-for-legal repository. The plugin describes every output as a draft for attorney review.

**What the skill is trying to catch.** Its targets are claims that would prompt a competitor's demand letter or a regulator's inquiry. It treats marketing's wish to call the product the best as something to work with, and proposes wording that keeps the energy while fixing the exposure. Legal's requirement, as the skill puts it, is that the claim be true, or at least not provably false.

**Research you should expect to see.** Before clearing copy, Claude is directed to research the standards currently in force for the applicable jurisdictions and media. Those may include the Federal Trade Commission (FTC), the National Advertising Division (NAD), state UDAP (unfair or deceptive acts or practices) regimes, platform-specific policies and regulators of healthcare, financial or children's products. Primary sources are to be cited with pinpoint references. Where Claude cannot verify a current standard, it is to flag the point for attorney verification and not assert the rule.

**How to read the tags.** Citations that come from model knowledge carry one of three tags.

- `[verify-pinpoint]` marks subsection letters, CFR subpart references and case paragraph numbers. The skill considers these the likeliest to be fabricated and says to check them against a primary source every time.
- `[verify]` marks items such as particular FTC enforcement actions, NAD decisions, state UDAP statutes, sector rules, platform policies, case holdings, thresholds and effective dates.
- `[settled]` marks stable, well-known references, for example FTC Act § 5 or Lanham Act § 43(a) as a concept. These rank lower in priority but still need verification before copy is approved.